A university IT lead wants a one-month trial in which everyone's new conversations open on the same model. Faculty have tuned their own preferences, though, and she fears that the trial will erase them and leave her with complaints if she rolls it back.

In Claude Desktop on third-party (3P), the trial is reversible. The key is `alwaysStartWithDefaultModel`, which starts every new chat, task, and Code session on the default model at its starting effort level rather than on the user's last choice.

```json
{
  "alwaysStartWithDefaultModel": true
}
```

When she turns the setting on, Claude Desktop keeps the model and effort choices that users saved earlier. If she turns it off at the end of the month, those earlier choices apply again, so faculty don't have to set them up a second time.